# Postmortem (Hypothetical): The Session That Lost Its Limit

**Product:** Claude Managed Agents over raw HTTP, beta `managed-agents-2026-04-01`.

**What happened.** A team started a session with a $25.00 budget, the hard spend cap that a session can be given. The work hit the cap and paused at `budget_reached`. Wanting it to continue, the on-call engineer posted this body to `https://api.anthropic.com/v1/sessions/$SESSION_ID`:

```json
{ "budget": null }
```

The plan was to restore a cap afterwards. That step was not possible.

**Why it could not be repaired.** Sending `null` is a one-way operation: once a session's budget is removed, it can never be re-added. Budgets are also create-only, so a session receives one solely through the request that creates it. The session carried on without any cap.

**What should have been sent.** Raising the cap would have resumed the paused work and kept a ceiling in place. An accepted budget update restarts work that is paused at `budget_reached`:

```json
{ "budget": { "type": "limit", "max_list_cost": { "amount": "4000", "currency": "USD" } } }
```

Here `"4000"` is in cents and means $40.00. The update qualifies only if the new cap is higher than the list cost consumed to that point.

**Notes added to the team's guide.**

1. Compare caps against list-priced spend, because that is what a budget measures.
2. Keep `currency` at `USD`, the only accepted value.
3. Treat a raise as adjustable. A cap can later be lowered again, provided the lower figure still exceeds what the session has consumed.
4. Send `{"budget": null}` only when the session should stay uncapped for the rest of its life.